After a refused Claude request has been retried, an application may need to know which model replied and where control changed hands. The response carries both: it names the answering model, which Python SDK code reads from `response.model` on the result of `client.beta.messages.create`, and each handover is marked by a `fallback` block. This holds for client-side fallback, the beta SDK middleware, just as it does for server-side fallback, in which the API retries.

```python
print("Served by", response.model)
```